Turn count gives a quick way to spot sessions at risk before upgrading self-hosted Claude Managed Agents from 0.16.0 or earlier: every 10,000 turns come to roughly 140 MB of events. Once a session's events reach hundreds of megabytes, it can be ended permanently unless two things change. The servers need more memory, and `limits.max_event_read_bytes` must be raised past that session's size.